**The trade-off in multi round-trip elicitation**

Multi round-trip elicitation, defined in Model Context Protocol (MCP) proposal SEP-2322 (created 2026-02-03), has a tool return a request for input and receive the answers in a later call. The proposal admits that this programming model is less appealing than `await`-style elicitation, where a tool simply waits for the answer in-line. Two benefits offset that. An MCP server can go from a single-process stdio server to a multi-process remote server without major rewrites, and developers have a single recommended way to do elicitation.